**Q: So here's my situation: a presenter pauses their screen share for a minute in my Windows app built on the Zoom Video SDK. I was going to unsubscribe the canvas on pause, since I figured you have to. Do I?**

You don't have to. According to the screen share example in the partner-built Zoom plugin in Anthropic's knowledge-work-plugins repository, the canvas subscription remains active when a share reaches `ZoomVideoSDKShareStatus_Pause`. The app can optionally show a "Share Paused" overlay. The example's pause handler makes no unsubscribe call; it looks up the tracked share and leaves room for a UI update:

```cpp
void HandleSharePause(IZoomVideoSDKShareAction* action,
                      IZoomVideoSDKUser* user)
{
    // Optionally show a "Share Paused" UI overlay
    // The canvas subscription remains active
    auto* sub = FindSubscription(action);
    if (sub) {
        // You could trigger UI update here
    }
}
```